**`annotations.title` and the `Tool` display-name exception in MCP**

`annotations.title` on a `Tool` creates an exception to a display rule in version 2026-07-28 of the Model Context Protocol (MCP) specification. The general rule, which applies to objects such as `Prompt`, says that `name` should be used for display when the human-readable `title` field is not provided. For a `Tool` that lacks `title`, `annotations.title` should be given precedence over `name`, provided that `annotations.title` is present.